**Worked example: matching requests to Drafts tools**

Suppose a writer keeps meeting notes in the Drafts app on a Mac and adds the Drafts plugin from the Claude marketplace. That plugin is a Model Context Protocol (MCP) server, which lets an AI assistant interact with the macOS app by way of AppleScript. The steps below pair each of the writer's requests with the tool whose name fits it.

1. The writer asks, "Find my notes about the spring launch." The searching tool is `drafts_search`.
2. The writer wants to read one of the results. For retrieval the server has `drafts_get_draft`, along with `drafts_get_drafts` and `drafts_get_current`.
3. The note needs a correction. Updating a draft belongs to `drafts_update_draft`.
4. A follow-up note should exist separately, so `drafts_create_draft` is the match.
5. The writer asks to open the new note, which points to `drafts_open`.
6. Next the writer wonders which Drafts actions are available and picks one to run. The two action tools are `drafts_list_actions` and `drafts_run_action`.
7. To finish, the writer asks to flag the follow-up, archive the original and trash a duplicate. The server includes `drafts_flag`, `drafts_archive` and `drafts_trash`, and a fourth tool with a similarly short name, `drafts_inbox`.

The session touches on thirteen tools: seven for retrieving, creating, updating, searching and opening drafts, two for actions, and the four named in the last step.